**What security rules does the SumUp plugin for Claude hold me to?**

According to its listing in the Claude plugin marketplace, the SumUp plugin enforces SumUp's security best practices throughout development, and it names four of them. API keys are kept on the server side. Handling of raw card data is prevented. Checkouts are created server-to-server. Unique transaction references are required, and the stated purpose of that rule is duplicate prevention. The practices are SumUp's own, and the claim that the plugin enforces them comes from the listing. They are described as applying throughout the development of a SumUp integration.